**Q: `AWS_ACCESS_KEY_ID` in our managed settings was blocking Claude Code from using the Enterprise Admin Console connection. If I delete it, the key is dead on developers' machines, right?**

No. Deleting it fixes the conflict, but it doesn't disable the key. The conflict arises when the computer's managed settings set a cloud credential and the console's base URL isn't the cloud provider's own service address. Removing the credential from the managed settings is one fix, and developers need to start Claude Code again afterward.

Sessions, background jobs, and programs that already hold the credential can go on using it, including at your base URL. If it must stop working on developers' computers, revoke it at your cloud provider as well.